**Q: Say my siege run uses up its rounds without a verified proof. Do I still get a write-up, and will it be honest about the gaps?**

You still get one. After the rounds of a math-proof siege run (the multi-agent skill in the math-proof Claude Code plugin) end, the judge writes a self-contained `proof.md`, a worker checks it, and the judge finalizes it. The file has a Status section that says plainly what is and is not proved.

Your case also triggers additional work. Unless the goal that the run ends on was both proved and checked twice during the rounds, there are extra revision passes and a last wave of full proof attempts before the judge finalizes `proof.md`.